Before connecting an agent to her company's own systems, an integration engineer wants to read how a sample does it with fake data. In the ACME retail example of Anthropic's anthropics/commerce-agents repository, two files hold the mock backends.

`api/mock_retail.py` defines `MockRetail`, the `StorefrontBackend` that sits over the fixture files. It also produces the price and review summaries shown on the product page.

`api/mock_merchant.py` defines `MockRetailMerchant`, the `MerchantBackend` over the same catalog. When a merchant change is applied, it is written back to that catalog. The file also has `execute_analysis_query`, which serves the analysis delegate, the component that handles analysis queries. It answers from a read-only SQLite view of the same state, so those queries read the shared data and cannot change it through that view.